**Sampling under Claude API version `2026-10-21`**

Claude API version `2026-10-21` samples Messages API requests with the default values of `temperature`, `top_p` and `top_k`, since those parameters can no longer be sent. The default `temperature` is 1.0. This matches what a `2023-06-01` request gets when it leaves the three parameters out. For models that already accept only the defaults, such as Claude 4.7 and later models, sampling is the same as before the upgrade.